Dana owns a landscaping company. Her numbers live in an accounting package, her leads in a CRM, her signed agreements in a contracts tool, and the rest in email and a shared calendar. Every week she copies details between them by hand.

The Small Business plugin for Claude is built for this spread of tools. It lets Claude work across accounting, payments, CRM, design, contracts, email, files and calendar. Dana describes the job she wants done in plain English. Claude then reads the data from her connected tools, does the work, and presents the result to her. She sees that result before anything sends, posts or pays, so no email or payment leaves without her review. The plugin needs a Pro, Max, Ultra, Team or Enterprise plan.